**`traceparent` on Claude Code's MCP requests**

`traceparent` is the header that passes W3C trace context, which lets the receiver of a request add spans to the caller's trace. With beta tracing active, Claude Code attaches it to MCP (Model Context Protocol) requests made over `http` or `sse`. The default has a condition: the header is added only when `ANTHROPIC_BASE_URL` is unset or points at the Anthropic API. With any other base URL, Claude Code leaves the header off by default.